Setting up a new workspace, changing one or archiving one can be automated with the Claude Admin API, which manages an Anthropic organization under `/v1/organizations/*`. From a shell, `ant beta:organization:workspaces create|list|update|archive` covers those tasks. The Python SDK has the same four operations plus `retrieve` for fetching a workspace, all on `client.beta.organization.workspaces`. The REST path behind both is `/v1/organizations/workspaces`.